Reporting on a specific month, quarter or year with Anthropic's finance plugin means naming that period in a form such as `2024-12`, `2024-Q4` or `2024`. This value is the `period` argument, and it comes second, after the period type. For a quarterly report on `2024-Q4`, the call looks like this:

```
/financial-statements quarterly 2024-Q4
```

It follows the pattern `/financial-statements <period-type> <period>` and runs the plugin's `financial-statements` skill.